Prompt caching takes up two lessons in the Claude Academy course "Claude with Amazon Bedrock": one on prompt caching itself and one on its rules. Ahead of them are single lessons on extended thinking, image support, PDF support and citations. Anyone searching the course outline for these topics should look under the part titled "Features of Claude".